# Test plan: regression tests for replaying Claude API history

These Python tests guard an application on Claude Mythos 5.2, a model with preserved thinking. The Claude API checks every `thinking` block against the history sent before it, and a client edit drops the later reasoning (`drop_block`) or fails the request (`error`).

**Test 1: storage returns what it was given.** Save a `messages` array, load it and compare.

```python
import json

def test_round_trip(store, messages):
    sent = json.dumps(messages)
    store.save(messages)
    assert json.dumps(store.load()) == sent
```

Fixtures should include runs of interior whitespace, varied number formats, unusual keys, and both string and block content. These are the things that drift when history passes through ORM objects, dataclasses or a "normalize" step, and the check tolerates only a limited, defined set of differences.

**Test 2: assistant turns are echoed.** Run a tool whose executor normalizes its arguments. Assert that the replayed `tool_use.input` still equals what the API produced and that the normalized version lives in a separate copy. Assert also that no text block was trimmed.

**Test 3: sent reminders never change.** Send a per-turn reminder, alter the application state that it described, and build the next request. The earlier reminder must be present with identical wording. A deleted, rephrased or regenerated copy is an edit.

**Test 4: system messages sit in legal positions.** Walk the array and confirm that every mid-conversation `role: "system"` message follows either a user message or an assistant message ending in a server-tool result. Any other placement returns a 400. Report that case under its own label, because it is not a thinking-binding failure.